**Q: I've been on the Claude API for a while and I'm noting down data handling per endpoint. Which endpoint do the advisor tool's terms cover?**

They cover `/v1/messages` used with the `advisor` tool. That is the Messages API endpoint, and it is the only one named as applicable for these terms.

The advisor tool, currently in beta, pairs a faster executor model with a higher-intelligence advisor model that gives guidance mid-generation. For your notes, the terms on that endpoint are:

- **Zero data retention:** eligible, with restrictions on Covered Models such as Claude Opus 5.6.
- **HIPAA:** not eligible.
- **Storage:** the advisor model's output comes back in the API response, and nothing is stored server-side afterward.